**Q: Why would month-end-prep look at my bank feed before matching Stripe or PayPal reports?**

A payout that arrives through a bank feed is already a line in your ledger, so the open question is whether that line has been matched. In Step 3 of the month-end-prep skill from Anthropic's small-business plugin, Claude fetches settlement reports for the same calendar month from whichever of PayPal, Square, Stripe or Shopify are connected. The skill says to check the bank feed first: find unreconciled bank lines that name a processor and list them, processor by processor, as the action items. That list comes before any CSV match is done.